Is this project still on 0.x of the Claude API's Python SDK, or already on 1.x? The answer decides whether a dependency bump is needed or only a call-site cleanup. First look up what the project declares, by finding the `anthropic` entry in `pyproject.toml`, `Pipfile`, `setup.py`/`setup.cfg`, `requirements*.txt`, `poetry.lock` or `uv.lock`. Then, if the environment can be run, ask the package itself through its `__version__` attribute:

```bash
python -c "import anthropic; print(anthropic.__version__)"
```